Marisol has forty saved pictures of living rooms on her phone, and whenever a contractor asks what look she wants, all she can say is "warm but clean." Shopping is no easier, because she has no name for the style to type into a search box.

Claude fits this problem because it can analyze images. Marisol uploads her saved inspiration pictures, and Claude identifies the design style that runs across them, pinning down the specific aesthetic. A named style helps her find pieces that match and gives her words for explaining her vision to contractors. Claude can then search across price ranges and show her where she can save money and where it is worth investing.